Describing an outcome, stepping away and returning to finished work is how Anthropic's Austin Lau summarizes a way of working that flips chat around. The user does not carry material over to Claude. Claude is instead pointed at a folder on the user's computer, connected to the apps the user already has, and told what is wanted. The workspace for this is in the Claude desktop app and is called Claude Cowork.